Hoping to automate her tests, a QA engineer scripts a Claude Code run with `-p` and expects her home-built alert forwarder to load. The events never arrive. Her forwarder is a custom channel, an MCP server that pushes events into a Claude Code session, and during the research preview it loads only through `--dangerously-load-development-channels`.

That flag depends on a confirmation prompt, so it needs an interactive session where Claude Code can display one. In non-interactive mode with `-p`, Claude Code ignores the flag and the channel doesn't register. Passing it through the Agent SDK has the same result. She tests by launching a normal interactive session and accepting the prompt there:

```bash
claude --dangerously-load-development-channels server:webhook
```

On Team and Enterprise plans, her organization must also have explicitly enabled channels, because the flag skips the allowlist only.